A value beginning with `rvc_`, such as `rvc_01Hq3Zt8KpWv5NcR2yLbXs7D`, identifies a Safety Case, Anthropic's investigation request in Enterprise Frontier Safeguards (beta). You meet it in the case file's name, in the name of the response file your team writes, and in the Safety Cases API; inside the file it's the `id` field. A value beginning with `wrkspc_` points to the sending workspace and sits in `workspace_id`, which holds `null` when no workspace is named by the messages.